Reviewing dependencies before a launch, Hana needs one answer for each library on her list: if someone reports a vulnerability, how soon will it be handled? One entry is the SDK her team uses for the Model Context Protocol (MCP).

The SDK's tier answers this. Under SEP-1730, the MCP SDK tiering proposal created on 2025-10-29, Tier 1 SDKs must address security issues within 7 days. That stated deadline is tied to Tier 1, the fully supported level. All tiers are encouraged to follow security best practices, which is encouragement rather than a time limit. The proposal also stated that the conformance tests, which check an SDK against the protocol, include security validation.

Hana can record "7 days" for a Tier 1 SDK and should not assume that figure for Tier 2 or Tier 3. SEP-1730 is Final and historical, so the current specification holds the authoritative requirements.